Halting work on a request, releasing the resources tied to it, and sending no response is the recommended (SHOULD) behavior for a Model Context Protocol (MCP) server in one case: the client has cancelled that request. Under specification version 2026-07-28, the trigger is a `notifications/cancelled` message naming the request ID. A server is still allowed to disregard the message if it does not know the request, has finished processing it, or cannot cancel it.